**Need a Python example: several questions about one book, sent as a Claude batch, with the book cached.**

Build each entry for the Message Batches API as a `Request` whose `params` is a `MessageCreateParamsNonStreaming`. Reuse one `system` list of text blocks in all of them, put `cache_control` on the large shared block, and change only `custom_id` and the user message. Identical cached content makes hits more likely, though in batches they are best-effort.

```python
import anthropic
from anthropic.types.message_create_params import MessageCreateParamsNonStreaming
from anthropic.types.messages.batch_create_params import Request

client = anthropic.Anthropic()

system = [
    {"type": "text", "text": "You analyze literary works.\n"},
    {
        "type": "text",
        "text": "<the entire contents of Pride and Prejudice>",
        "cache_control": {"type": "ephemeral"},
    },
]
questions = {
    "my-first-request": "Analyze the major themes in Pride and Prejudice.",
    "my-second-request": "Write a summary of Pride and Prejudice.",
}

message_batch = client.messages.batches.create(
    requests=[
        Request(
            custom_id=custom_id,
            params=MessageCreateParamsNonStreaming(
                model="claude-opus-5-6",
                max_tokens=1024,
                system=system,
                messages=[{"role": "user", "content": question}],
            ),
        )
        for custom_id, question in questions.items()
    ]
)
```